**Two of us test differently: she uses cURL, I use `ant messages create`. Can we share one snippet that pulls out Claude's answer text, or do the outputs have different shapes?**

Share it. The Messages API response has the same fields whether cURL receives it or the `ant` CLI prints it. It's a JSON object marked `type: "message"` and `role: "assistant"`. Here is the relevant part, with other fields omitted:

```json
{
  "type": "message",
  "role": "assistant",
  "content": [
    {"type": "text", "text": "Here are some effective search strategies..."}
  ]
}
```

`content` is an array of blocks, not a string. Have your snippet loop over that array, select each block whose `type` is `"text"`, and read that block's `text` field, which holds Claude's words.